Designing a database table to mirror Anthropic's record of each customer, a developer at a data-labeling reseller needs to know which columns can be empty.

The record is a Claude API user profile. Anthropic's example creates one with only `access_type="passthrough"`, a `reference_id` and a `country`. This excerpt of the response shows how the rest comes back:

```json
{
  "name": null,
  "external_user_details": {
    "reference_id": "cust-8f2a1c",
    "onboarded_at": null,
    "account_status": null,
    "entity_type": null,
    "country": "US",
    "name_hash": null,
    "email_hash": null
  },
  "metadata": {},
  "programs": {
    "cyber": null
  },
  "enforcement_status": "unrestricted",
  "enforcement_actions": []
}
```

Unset details such as `name`, `entity_type`, `onboarded_at`, `account_status`, `name_hash` and `email_hash` return as `null`, so those columns should allow it. In this example `metadata` is an empty object, `programs` holds `cyber` as `null`, `enforcement_status` is `"unrestricted"`, and `enforcement_actions` is an empty list.